**The Users endpoints of the Claude platform's beta organization API**

An organization on the Claude platform has members, and the beta organization Users API is the set of HTTP endpoints for viewing and managing them. It consists of five endpoints, all under the path `/v1/organizations/users`: List Users, Get User, Update User, Remove User and Sign Out User.

```
GET    /v1/organizations/users
GET    /v1/organizations/users/{user_id}
POST   /v1/organizations/users/{user_id}
DELETE /v1/organizations/users/{user_id}
POST   /v1/organizations/users/{user_id}/sign_out
```

Two of the five use `GET`. List Users, the only endpoint whose path contains no user ID, lists the organization's members. Get User adds `{user_id}` to the path and retrieves that one member of the organization.

Get User shares its path with two other endpoints, and the HTTP method tells the three apart. A `POST` to `/v1/organizations/users/{user_id}` is Update User, which updates the member's organization role. A `DELETE` to the same path is Remove User, which removes the member from the organization.

The fifth endpoint, Sign Out User, is also a `POST`, but its path ends in `/sign_out`. It signs a member out of Claude everywhere, and it does so without removing them from the organization. The two `POST` endpoints therefore do different jobs: the one without the suffix changes a role, and the one with the suffix signs a member out. Of the five, Remove User is the endpoint for ending a person's membership.